**When to split a task across several Claude API calls**

A developer who must look at what Claude produced partway through a job, or who must force the work through a fixed pipeline structure, can send the task as sequential API requests. That technique is called explicit prompt chaining. Outside those two needs it is often unnecessary, because current Claude models (Claude 4.6 and later, among others) work through most multistep reasoning on their own, using adaptive thinking and subagent orchestration, which is the delegation of work to specialized subagents.